**New here. My agent's reasoning is the longest part of its history, so I want a cache breakpoint right on it. Where does the marker go?**

It goes somewhere after the reasoning. On the Claude API a cache breakpoint is marked with `cache_control`, and a thinking block can't carry that field. The thinking block is cached as part of the content that precedes a later breakpoint, such as one on a tool result:

```text
User:      What's the weather in Paris?
Assistant: [thinking 1] [tool_use]
User:      [tool_result, cache breakpoint]
```

Here `thinking 1` is covered because it sits before the breakpoint. In a tool loop, the history is cached when you send the request that contains the tool results, and its thinking blocks are included at that moment.